When people invited by email (beta) suddenly can't open a Claude artifact on a Team or Enterprise plan, an owner may have turned off email invitations. The block lasts until the setting is on again. Invitations already accepted remain in place, while the 30-day clock on pending ones keeps counting from the send date. One group is exempt: colleagues whose invited address is at a company-verified domain, while they are signed in to another organization under the same parent organization. Their access also requires an Enterprise beta setting to be on, called "Email invitations within your parent organization."